**Making the payer visible in the Python call**

If you want the code itself to show that your organization pays, rather than leaving the billing field out, write the policy into the request. In the Linked billing beta, that takes the beta method, the beta header and the customer's profile ID:

```python
import anthropic

client = anthropic.Anthropic()

message = client.beta.messages.create(
    model="claude-opus-5-6",
    max_tokens=1024,
    messages=[{"role": "user", "content": "Hello, Claude"}],
    betas=["user-profiles-billing-2026-10-01"],
    user_profile_id="uprof_01HV9Z",
    billing_policy={"type": "billing_policy", "bill_to": "self"},
)
```

The value that names you as the payer is `"bill_to": "self"`. It is refused with `linked_billing_required` when Anthropic has limited your organization to billing customers.